Twenty versions is the page size when the Claude Plugins API lists a Plugin's versions and the request specifies nothing else. A page can be as small as 1 item or as large as 1000. On the List Plugin Versions endpoint, which serves Claude Enterprise organizations without HIPAA readiness enabled, the page size is chosen with the `limit` query parameter:

```bash
curl "https://api.anthropic.com/v1/organizations/plugins/$PLUGIN_ID/versions?limit=100" \
    -H 'anthropic-version: 2026-10-21' \
    -H "Authorization: Bearer $ANTHROPIC_API_KEY"
```